A setup script that edits a Claude Managed Agents agent may want to log which version the edit produced. With the Go SDK, the answer arrives in the response to the update itself. The beta call `client.Beta.Agents.Update` hands back the updated agent together with an error. Once the error is confirmed to be `nil`, the number for the log is the returned agent's `Version` field, formatted with `%d`.

```go
changed, err := client.Beta.Agents.Update(ctx, agent.ID, anthropic.BetaAgentUpdateParams{
    Version: anthropic.Int(agent.Version),
    System:  anthropic.String("You are a coding assistant. Keep answers short."),
})
if err != nil {
    panic(err)
}
fmt.Printf("Agent is now at version %d\n", changed.Version)
```